Vending-machine restockers want to ask Claude how many items are left in a given machine. The operator's Java application already holds a `StockService` object wired to its database, and the developer was about to stash it in a static field so that tool code could reach it.

That workaround isn't needed. In the Java SDK's tool runner (beta), which executes tools whenever Claude calls them, a `BetaRunnableTool` joins an input class to a lambda. A lambda can use objects the application already has, in the same way a weather tool can call a `WeatherService`. It receives Claude's arguments already parsed into an instance of the input class and returns a `BetaToolResultBlockParam.Content`; text is wrapped with `ofString()`:

```java
StockService stockService = new StockService();

BetaRunnableTool checkStock = BetaRunnableTool.of(
    CheckStock.class,
    input -> BetaToolResultBlockParam.Content.ofString(
        stockService.itemsLeft(input.machineId)));
```

Here `itemsLeft` is the operator's own method and returns a string.